**Q: My guess is that Antwork's post-ideas feature is ordinary brainstorming that ignores my account's history. True?**

Antwork describes it differently. The `antwork-ideas` skill in the Antwork social-media plugin for Claude is for content ideas, hooks or angles for social posts that are grounded in what has actually worked for your account. Its description sets this apart explicitly with the words "not generic brainstorming." By that description, when you ask `antwork-ideas` for hooks or angles for your next posts, the suggestions are supposed to rest on your own account's past successes.